**plan-payroll: when the payroll system fails**

In Anthropic's Small Business plugin, the plan-payroll skill does not abort if the payroll system fails. It switches to the run sheet path, a person-by-person sheet for manual entry, so the owner still has a payroll they can run. When blockers or missing write access prevent the run from being staged or synced into the books, the Step 4 recap states this and delivers the run sheet along with a journal-entry summary for the bookkeeper to key in. Which path applies is decided by the blocker check in payroll-prep, the skill that prepares the run.